A link inside the project folder can point to a file far outside it, and a parent-directory segment (`..`), an absolute location beyond the root, or an encoded sequence like `%2e%2e%2f` can reach outside just as well. Code serving Claude's file requests refuses all of these. It relies on the path utilities built into the language, which in Python means `pathlib.Path.resolve()` and then `.is_relative_to(root)`. Functions such as `open()`, `writeFile` and `unlink` must never receive the unchecked value. That value is the `path` input of `str_replace_based_edit_tool`, the Claude API's text editor tool.